An MBA student facing an empty sheet wants to compare how several public companies actually perform and does not know which columns to lay out first. The comps-analysis skill in Anthropic's anthropics/financial-services repository has Claude start the Operating Statistics & Financial Metrics part of a comparable company analysis with seven core columns:

1. Company, with names formatted consistently
2. Revenue, the size metric, which can be LTM (last twelve months), quarterly or annual depending on context
3. Revenue Growth, the year-over-year percentage change
4. Gross Profit, revenue minus cost of goods sold
5. Gross Margin, gross profit divided by revenue, showing fundamental profitability
6. EBITDA, earnings before interest, tax, depreciation and amortization
7. EBITDA Margin, EBITDA divided by revenue, showing operating efficiency

Further metrics are optional additions, chosen according to the industry or the purpose of the analysis.